**`ReviewWritesCasesNamingTheKey` beside `ReviewCreatesSummariesAndNotices`**

These are the review role's two `s3:PutObject` statements in the review-only Amazon S3 Terraform file for Enterprise Frontier Safeguards (EFS). Each requires SSE-KMS with the ARN of the bucket's key, and each excludes the source identity (`aws:SourceIdentity`) `anthropic-efs-review-removal`. `ReviewWritesCasesNamingTheKey` targets `review-cases/*` and sets no `If-None-Match` condition. `ReviewCreatesSummariesAndNotices` targets `review-summaries/*` and `review-notices/*`, and adds this line to require the header:

```hcl
Null = { "s3:if-none-match" = "false" }
```